`between_tools` and `disabled` are the two values of `thinking.type` that switch off up-front reasoning on Claude Platform, and three recent models split between them. Claude Sonnet 5.5 wants the first:

```json
"thinking": {"type": "between_tools"}
```

Claude Opus 5 and Claude Haiku 5.5 want the second:

```json
"thinking": {"type": "disabled"}
```

One limit is shared by all three models. The off setting holds only while effort (`output_config.effort`) is `high` or lower.